# Questions About Serving as an MCP Maintainer

**What does a Maintainer look after?**
In the Model Context Protocol (MCP) project, a Maintainer is steward of a named area, which can be an SDK, a tool, a docs area or a group. The Maintainer owns that area's operational health: test stability, documentation currency, the release process and milestone planning.

**Is there work beyond the area's upkeep?**
Yes. Maintainers review escalated decisions within the project's escalation timelines. They also make sure that proposals reaching the Core Maintainers are refined and account for impact across the ecosystem.

**Whom does a Maintainer represent?**
Inside the project, a Maintainer speaks for the users of the area and joins roadmap and governance discussions as well as the GitHub and Discord channels. Outside it, a Maintainer represents MCP when asked. An employer's interests come second, since acting for the project over any employer is a requirement of the role.

**What preparation does the role take?**
A candidate has spent six months or more as a Member, the role for established and active contributors, with sustained contributions. The candidate leads or owns something concrete, knows the roadmap, the design principles and the area's use in practice, and has completed security and governance onboarding.

**Does the role involve developing other people?**
Mentoring Members and sponsoring future Maintainers are both listed duties.

**Can a Maintainer advance further?**
Sustained contribution as a Maintainer can lead to an invitation to become a Core Maintainer. That role provides project-wide technical leadership and carries administrative rights on all repositories.